Before a Zoom App starts Collaborate mode (real-time shared state for everyone in a meeting), the example in the Zoom plugin for Claude declares what the app will use. The list covers starting and watching collaboration (`startCollaborate`, `onCollaborateChange`), messaging between app instances (`connect`, `postMessage`, `onConnect`, `onMessage`) and reading the meeting's ID (`getMeetingUUID`). These names go in a `capabilities` array next to `version: '0.16'`, and the object is passed to `zoomSdk.config()` from the `@zoom/appssdk` package:

```javascript
import zoomSdk from '@zoom/appssdk';

await zoomSdk.config({
  capabilities: [
    'startCollaborate', 'onCollaborateChange',
    'connect', 'postMessage', 'onConnect', 'onMessage',
    'getMeetingUUID'
  ],
  version: '0.16'
});
```